Monday morning, ML engineer Rafael starts Claude Code, which his team runs through Vertex AI. His first request hangs for minutes before an error finally appears, and the cause turns out to be Google Cloud credentials that expired over the weekend.

A newer version shortens that wait. Claude Code 2.1.228 (August 11, 2026) improved Vertex AI credential handling: when Google Cloud credentials were expired or missing, Claude Code failed within seconds. Earlier versions kept retrying for minutes.

Rafael can check what he has installed:

```
claude --version
```

On 2.1.228 or later, bad credentials still cause a failure, and he still has to supply valid ones. The difference is that he finds out within seconds and can fix the credentials right away.